**Side by side: two ways to get progress update text from Claude Sonnet 5.5**

Progress updates are the notes with which Claude introduces its tool calls. On `claude-sonnet-5-5`, two thinking settings let an application pick them out reliably.

| | `display: "updates"` | `type: "between_tools"` |
|---|---|---|
| Beta `thinking-display-updates-2026-08-18` | Required | Not needed |
| A `thinking` block with text is | A progress update | A progress update |
| Point to remember | Omitting the beta returns a 400 `invalid_request_error`, exactly as an unknown `display` value would | The response contains no reasoning blocks |

**When `between_tools` fits.** It suits an application on Claude Sonnet 5.5 that would rather send no beta and has no use for reasoning blocks.

**When `"updates"` fits.** It suits code shared with the other models that write updates as `thinking` blocks: `claude-sonnet-5-6`, `claude-opus-5-6`, `claude-opus-5-5`, `claude-fable-5-2`, `claude-fable-5-1`, `claude-fable-5`, `claude-mythos-5-2` and `claude-mythos-5-1`. Any model not named here emits such notes as `text` blocks.

**A model detail.** Claude Sonnet 5.5, like Claude Sonnet 5.6 and Claude Opus 5.6, turns a note into an update only if it runs longer than a sentence or two. Briefer comments arrive as `text`, so an interface should render those too.

**Where the feature runs.** Progress updates have beta status on the Claude API, Claude Platform on AWS, Amazon Bedrock, Microsoft Foundry, and Claude Models on Google Cloud in both the Anthropic-managed and Google-managed forms. On Amazon Bedrock's bedrock-runtime, the beta belongs in the request body:

```json
{
  "anthropic_beta": ["thinking-display-updates-2026-08-18"]
}
```

The feature is eligible for zero data retention (ZDR), subject to restrictions on Covered Models.